Scanned ship manifests at a maritime history archive can be very large. The archive's Ruby importer reads each one into a string before sending it to the Claude API, and the worker's memory use climbs with every big scan. The archivists would also like the file name to travel with the upload.

In the Anthropic Ruby SDK, an upload parameter such as `file:` on `anthropic.files.upload` accepts several forms: raw contents like `File.read("/path/to/file")`, a `StringIO`, or a `Pathname`. The `Pathname` form suits this importer, because it sends the file name and avoids paging a large file into memory.

```ruby
require "pathname"

anthropic = Anthropic::Client.new
file_metadata = anthropic.files.upload(file: Pathname("/path/to/file"))
puts(file_metadata.id)
```

The call returns file metadata, and its `id` is what the last line prints. Raw contents or a `StringIO` still work for data the program already holds.